Alan Cowen, the founder of Hume AI, did his PhD research in Psychology at Berkeley, where he pioneered the use of AI to understand human emotions, according to Anthropic's Hume AI case study. The case study says his research revealed that traditional approaches missed over 80% of the information present in human expressions.